**Design note: where text goes in a custom Claude for Android widget**

Some of the home screen widgets that Claude builds on Android (a beta for the Pro, Max, and Ultra plans) accept text. Anyone planning a capture or note-taking widget should know how that text enters, where it travels, and who can see it.

**Entry.** Each submission holds up to 500 characters. You either type in a sheet that the Claude app shows, or choose "Send to widget" from another app's share or text menu.

**Destination.** The text can go to Claude, a connected app, or a site you allowed, and the sheet tells you which. Keep passwords, verification codes, and similar sensitive information out of it. Typed or shared text is also one way that finance, health, or fitness information can reach a widget, even though widgets can't use most apps in those categories. A connector you add yourself, a website, or an email can carry it in as well.

**Choosing a target.** Google Sheets works, while Claude Docs, Claude Data, Zapier, Square, Amazon Selling Partner, the connector that starts Claude Code sessions, and sites that need a key do not.

**Confirmation.** A widget normally alters a connected app only after a tap. Expect "Tap again" in most cases before a delete or similar action runs. Sometimes the app presents the details and asks, such as before an email or message is sent or when the widget also uses Claude.

**Visibility.** Claude can check outgoing content, including between your taps, and those safety checks count toward your usage limits. Your home screen app can read whatever the widget displays and can press its buttons.